The `context_window` field of the Claude API's legacy Messages usage report (`GET /v1/organizations/usage_report/messages`) labels a request `"0-200k"` or `"200k-1M"` by comparing its prompt size with its model's long-context boundary. Where the report cannot determine that boundary, it uses 200k instead. Usage stored before this boundary-based classification took effect may still be reported under its earlier value until it expires, at any `bucket_width` (the report's time granularity). Billed amounts are not affected.